To change a secret that a Claude Tag Bundle already holds for an outside service while keeping the same credential identifier, send a POST request whose path names both objects. The Bundle's identifier begins with `capp_`, and the credential's identifier begins with `apc_`. This operation is the Claude API's beta Update Bundle Credential endpoint.

```bash
curl https://api.anthropic.com/v1/organizations/claude_tag/bundles/$BUNDLE_ID/credentials/$CREDENTIAL_ID \
    -H 'Content-Type: application/json' \
    -H 'anthropic-version: 2026-10-21' \
    -H 'anthropic-beta: experimental-claude-tag-2026-10-21' \
    -H "Authorization: Bearer $ANTHROPIC_API_KEY" \
    -d '{
          "display_name": "Internal billing API"
        }'
```